A developer making a library-catalog assistant on a Windows laptop signed in from her Linux terminal, then launched her Python script from PowerShell. The script behaves as if she had never signed in.

On Windows, Anthropic's `ant` CLI can be installed inside Windows Subsystem for Linux (WSL) with the curl command:

```bash
curl -fsSL https://platform.claude.com/install/ant.sh | sh
```

One condition comes with that setup. If you sign in with the CLI inside WSL, using `ant auth login`, you also need to run your code inside WSL so that it finds your sign-in. Her login happened in WSL while her script ran outside it. The fix is to run the Claude Managed Agents (beta) script from the WSL terminal, where the Anthropic SDK uses the signed-in credentials automatically unless `ANTHROPIC_API_KEY` is set.